**Client-side refusal fallback middleware (Claude SDKs, beta)**

The client-side refusal fallback middleware is a beta feature of the Claude SDKs. It watches Create a Message responses for `stop_reason: "refusal"`. When one arrives, it sends the request again using the entries of a fallback list that you supply, trying them in order. The category of the refusal makes no difference: every category qualifies. Nothing other than a refusal starts a retry, so if the first request fails with an error, your code receives that error as it normally would.